The scverse quality control guidelines of the single-cell-rna-qc skill, in Anthropic's bio-research plugin, filter cells using MAD (Median Absolute Deviation) bounds:

```
MAD = median(|X - median(X)|)
Outlier bounds = median ± n_MADs × MAD
```

Lowering the number of MADs makes filtering more stringent. The guidelines suggest considering this in three situations: high ambient RNA contamination is suspected, many low-quality cells are observed in the visualizations, or downstream analysis shows quality-driven clustering.